A data-pipeline developer has one agent clean a CSV file and another chart it. She planned to paste the file contents into messages between them, and she worried that the cleaner's long conversation would clutter the charting agent.

Within a multiagent session of Claude Managed Agents (beta, header `managed-agents-2026-04-01`), neither is a problem. All agents share one sandbox, one filesystem and the same vault credentials, so a file the cleaner writes is there for the charting agent to read.

Conversation is kept apart. Every agent runs in its own session thread, which is a context-isolated event stream holding that agent's own conversation history. The charting agent's history does not contain the cleaner's turns. She can have the cleaner save its output to the filesystem and have the lead agent name the path when it delegates the charting task.